Front-end engineer Tomás has been asked to add a panel with a button to the email agent demo from the anthropics/claude-agent-sdk-demos repository. He is unsure where the panel's data comes from and how a click reaches the backend, and he has started sketching his own fetch logic.

The demo's UI State and Components System already supplies both. Each custom React component receives `ComponentProps<T>`, a TypeScript interface with two props:

```typescript
interface ComponentProps<T> {
  state: T;
  onAction: (
    actionId: string,
    params: Record<string, any>
  ) => void;
}
```

`state` holds the current UI state data, typed as `T`. `onAction` triggers an action from the component, given the action's ID and its parameters, and returns nothing. For an action with the ID `update_my_state` that takes a `name`, Tomás's click handler calls `onAction('update_my_state', { name: 'Invoice' })`.